**Three Claude API workloads here: a live chat helper, a tool-using agent that occasionally never wraps up, and a report writer that rambles. Same limit for all?**

Give each the limit that matches its problem. The chat helper has a user waiting, so limit seconds: a task timeout in your code, with the elapsed time shown to the model. The agent's risk is loops, so limit calls: a cap on calls per task in your code, preceded by a last-call message. The report writer's replies run long, so limit tokens: `max_tokens` on each response, treated as a backstop, and a task budget across the loop. In each pair the first item is enforced and the second is only seen by the model. Set every limit above what healthy tasks need.